A platform engineer's company reaches Claude through an internal gateway that exposes models under house nicknames. The nickname used for the shopping assistant points to Claude Sonnet 5.5, yet the agent seems to treat it as an older model.

In the anthropics/commerce-agents config, the runtimes read the Claude version out of the `model` string. A `model` value that holds no Claude id, such as a gateway alias or a Bedrock profile ARN, counts as an earlier model, and the agent then runs the turn loop meant for earlier models.

The fix is the `underlying_model` field. When a later model sits behind the alias or ARN, set `underlying_model` to the id behind it, here `claude-sonnet-5-5`. The merchant config's `analysis_model` is a separate matter: it is read from its own id.